**The compaction model condition for kept thinking**

The model that runs a compaction request on the Claude API (beta, `compact-2026-09-04`) affects whether thinking in kept turns, the turns after the compaction block, stays valid. That model must have preserved thinking, as claude-opus-5-6 does. The requirement covers every compaction request made since the thinking block was produced, not just the most recent one. A turn carried through two compactions therefore needs both to qualify. Sending every compaction request to the conversation's own model is one way to satisfy this.